Anthropic's policy for governmental requests for user information includes an evaluation of every request it receives. The purpose of the evaluation is to ensure that the request is legally valid. It applies to each request individually, so a government request for information about a customer or end user of Anthropic's services is examined for legal validity rather than being accepted simply because it comes from a government.